**Q: I came across a plugin called Deid in the Claude marketplace. What does it actually do with my document?**

Deid is a plugin in the Claude plugin marketplace that hands Claude the text of a document after names and other personal information have been swapped for placeholders. That swap takes place on your own computer. When Claude answers, the original information is put back into the answer, and that step also happens on your computer. Claude therefore works from the placeholder version of the text, while the answer you read has the real names and details restored. The plugin has one stated requirement: the Deid application on a Mac.